Do sessions get their own files when webhooks trigger a self-hosted worker for Claude Managed Agents (beta)? With the example handler, they do not. One process runs every item the handler claims, and a second delivery's items can run while the first delivery's are still in progress. The case calling for care is several sessions attaching the same memory store, which raises the question of isolating them from one another. The filesystem they have in common covers the working directory, `/workspace`, as well as `/mnt/memory`.